A bike-share operator's dashboard lets dispatchers chat with Claude, attach ride logs, and ask for computed station totals. The developer drew one box around all of it, labeled "nothing kept," because every action begins as the same kind of API call.

The workspace is on Enterprise Frontier Safeguards (EFS), a beta on Claude Platform, and the box is too big. EFS covers Messages API requests in that workspace regardless of model, so Anthropic doesn't retain those prompts and responses. It does not cover data that platform features store for their own use, even within a Messages API request. Examples are Files API uploads, code execution containers, Batch API results, and Claude Managed Agents sessions. The dispatcher chat belongs inside the box. Uploaded ride logs and the containers that compute totals belong outside it, and each of those features' retention should be checked separately.